"Parse, don't validate" is a rule in the `CLAUDE.md` of `anthropic-sdk-typescript` that leaves type checking to the language's type checker. Runtime type checks belong only where code can't continue without the type, such as an error code that must be a string to dispatch on. Before adding `typeof` or `instanceof`, a contributor's PR description names the real input that reaches it and whether the rest of the SDK checks that value. Exempt are `null` checks on optional values, security or permission decisions, a tool runner parsing a model's tool input into the tool's declared type, and reading into a possibly non-object error body where the read would throw.